Suppose a memory import from another AI provider left out something you want Claude to know. You can add it in two ways under Claude's new memory experience. One is to ask Claude in chat. The other is in Settings: select "Manage" beside **Your memory** in **Settings > Your Claude**, or open **Settings > Memory** if you have the older layout, and enter the information in the box labeled "Tell Claude what to change or remove."